Claude Enterprise billing, under a typical agreement, has two components. The first is a platform fee charged per member. The second is consumption, which is pooled across the organization and measured in tokens, the small chunks of text that Claude counts as it reads input and writes responses. This structure is typical and not universal, so an admin who needs the exact terms for their company should check the company's contract, which is the source of truth.